**Inviting someone by phone in the Zoom Video SDK for Linux**

Dialing out to a telephone needs a country code, a phone number and a display name, passed to `inviteByPhone(countryCode, phoneNumber, displayName)`. The countries supported can be listed with `getSupportCountryInfo()`, and an invitation is withdrawn with `cancelInviteByPhone(success_callback, fail_callback)`, which takes a success callback and a failure callback. In the partner-built Zoom plugin's singleton-hierarchy guide (anthropics/knowledge-work-plugins), this PSTN dial-out feature lives on the Phone Helper, `IZoomVideoSDKPhoneHelper`, reached through `getPhoneHelper()`.

```cpp
IZoomVideoSDKPhoneHelper* phone = video_sdk_obj->getPhoneHelper();
phone->inviteByPhone(countryCode, phoneNumber, displayName);
```